A Claude Enterprise organization that lists its spend limits does not get them in creation order. The `organization` limits lead, `seat_tier` comes second, `rbac_group` third, `organization_service` fourth and `user` last. Limits that share a scope type (the category of what a limit covers) are arranged in a fixed order that differs from creation order. This grouping is the behavior of List Spend Limits in the Claude API, reached at `GET /v1/organizations/spend_limits` with the beta value `spend-limit-reads-2026-09-26` in `anthropic-beta`.